Parquet files keep landing in a bucket each day, though the developer of a bird-identification journal never scheduled any report. He also has to fill in an asset register describing how the bucket is configured.

The CloudFormation template for an Enterprise Frontier Safeguards (EFS) Amazon S3 bucket on Claude Platform sets up these daily S3 Inventory reports. They cover all object versions under `slab/`, `media/`, `safeguards-data/slab/` and `safeguards-data/media/`. They are written to the same bucket under `inventory` or `safeguards-data/inventory` and expire after 14 days.

For the register, the bucket has:

- versioning enabled and all four public access blocks set to `true`
- the tag `anthropic-efs-template-version` with value "2"
- default `aws:kms` encryption with `BucketKeyEnabled: true`
- a `SYMMETRIC_DEFAULT` key with rotation enabled, administered by the account root

He should leave these settings alone, since the bucket configuration is not edited after deploying, except to set `ReviewExpiryDays`.